`vouch-witness` evaluates a target document against a markdown checklist. It is one of the components of Vouch, a plugin in the Claude plugin marketplace. Its output is a witness report with three parts: per-section pass/fail results, a severity-weighted score and follow-up questions. Those questions are sourced from the markdown.